**Most Zoom Workspaces reservation endpoints seem to have a non-admin scope, but I think fetching a particular user's reservations doesn't. Am I reading that properly?**

Yes. In the granular-scopes reference of the Zoom plugin (Anthropic's knowledge-work-plugins repository), Get a user's workspace's reservations is listed only with `workspace:read:list_reservations:admin`. These reservation endpoints each have a plain scope and an `:admin` variant:

- Create a reservation: `workspace:write:reservation`
- Update a reservation: `workspace:update:reservation`
- Delete a reservation: `workspace:delete:reservation`
- Get a workspace reservation by reservationId: `workspace:read:reservation`
- Get a workspace's reservations: `workspace:read:list_reservations`
- Check in/out of a reservation: `workspace:write:events`

The workspace-level and user-level listings share the `list_reservations` resource, but only the workspace-level one is shown with the plain form. Check-in and check-out use `events` instead of `reservation`.